All requests succeed and every log line is green, yet the Claude event history kept by a wedding-planning app has small holes that never fill. Its poller ends each time range at the current clock time, then starts the next range from there.

The poller uses window polling on the Compliance API Activity Feed, and its `created_at.lt` upper bound is too close to the present. Activities become queryable within 1 minute of occurring, so one that happened just before the bound may not be indexed yet. Once `created_at.gte` advances past it, no later window returns it. The loss is silent and permanent.

The fix is to set `created_at.lt` at least 1 minute in the past: a run at 08:01:00 should end its window at 08:00:00 or earlier. That minute is the documented indexing lag, not a soft recommendation, and Security posture activities can take longer still.